**Q: Competitor analysis and product specs: how much do they matter in Brand Voice discovery?**

Comparatively little. Tribe AI's Brand Voice plugin, in its discover-brand skill, labels them CONTEXTUAL and assigns a trust weight of 0.3, against a baseline of 1.0 for official brand documentation. CONTEXTUAL material is background information that informs the brand but doesn't define it directly. Competitor analysis documents and product documentation belong here, along with industry reports and design files that lack explicit brand guidelines. The skill's examples include a Figma component library that is visual only, a document titled "Competitive Landscape Q3 2024", and product feature specifications.